Which credential was added to the Claude Code agent proxy, of what kind, under what name, and in which profile? One entry in the Compliance API feed (`GET /v1/compliance/activities`) answers all four questions. The identifier, such as "apc_01HX...", is in `credential_id`. The kind is a string in `credential_type`, with example values "mtls", "github_app", "basic" and "bearer". The name is `display_name`, and the owning agent proxy profile is `profile_id`. The entry is the `CcrAgentProxyCredentialCreated` object, whose `type` is `ccr_agent_proxy_credential_created`, and it omits the secret itself.